**I follow prediction markets more than coins. I assume the Gemini plugin for Claude only handles crypto prices, so it's no use to me, right?**

That assumption is mistaken. The Gemini MCP plugin in the Claude plugin marketplace covers the Gemini exchange's prediction markets as well as its crypto market data. Through it, Claude can see prediction-market events and the tradable contracts attached to them. Two of the plugin's tools are named for this purpose:

```
gemini_list_prediction_events
gemini_get_prediction_event
```

Keep in mind that the plugin is read-only. Claude can look up prediction events and their contracts and reason about them with you, and the listing states that the server never moves funds.